**Q: I'd love to make a voice-note widget that shows up right in the conversation, but it needs the microphone. Doesn't the sandbox rule that out for MCP Apps?**

You can ask for it. An MCP App is an interactive HTML interface served by a Model Context Protocol (MCP) server, and web hosts typically render its HTML in a sandboxed iframe within the conversation, which restricts access to the parent page. The UI resource's `_meta.ui` object can include `permissions`, which requests additional capabilities such as the microphone or camera. The same object can include `csp`, which controls the external origins the app can load resources from. Your widget would request microphone access through `permissions`.